Marek runs cooking workshops through a Vue app he wrote himself. He wants a button that turns his camera on and shows him his own picture, so he can check that the stove is in frame.

The Zoom plugin for Claude (anthropics/knowledge-work-plugins) covers this in its Vue 3 example for the Zoom Video SDK. The function awaits `startVideo()` on the media stream. Because `attachVideo` takes a user ID, it then asks the client for the local user with `getCurrentUserInfo()`. That `userId` goes to `attachVideo` along with `VideoQuality.Video_360P`, and the returned element is appended to the container. The `client`, `stream` and `videoContainer` names are Vue refs, and the stream is set after joining.

```typescript
const startVideo = async () => {
  if (!stream.value || !client.value) return;
  await stream.value.startVideo();

  const currentUser = client.value.getCurrentUserInfo();
  const element = await stream.value.attachVideo(
    currentUser.userId,
    VideoQuality.Video_360P
  );
  videoContainer.value?.appendChild(element);
};
```